# Review exercise: predicting search result citations

These problems cover `search_result` content blocks in the Claude Messages API, sent to `claude-opus-5-6` with `"citations": {"enabled": true}` on every result. A search result has a `source`, a `title`, and a `content` array that may hold more than one text block.

**Problem 1.** A shipping policy covers rates, delivery times and returns, all in one text block. Claude cites it for a question about returns. What is in `cited_text`?

*Answer:* The whole policy. With a single block, every citation of that result returns the full text.

**Problem 2.** The policy is rewritten as three blocks in the order rates, delivery times, returns. It is still one search result. What changes?

*Answer:* Claude has finer boundaries to cite. A citation of the returns passage alone has `start_block_index` 2 and `end_block_index` 3, and `cited_text` contains that passage and nothing else.

**Problem 3.** A citation of the same result shows `start_block_index` 0 and `end_block_index` 2. Which passages does it cover?

*Answer:* Rates and delivery times. The end index is exclusive, so returns is left out, and `cited_text` is the first two blocks concatenated.

**Problem 4.** The policy appears directly in the first user message, and a custom tool later returns a warranty page as a search result. Which `search_result_index` does the warranty page get?

*Answer:* 1. The policy is 0, because numbering follows request order across user content and tool results alike.

**Problem 5.** Which other Claude feature cites ranges of text blocks by index?

*Answer:* Custom content documents in the Citations feature follow the same model.